Claude for Word, Anthropic's Microsoft Word add-in for Pro, Max, Team, and Enterprise plans, can be asked to add new content to a document or to standardize its terminology. "Add a fourth risk addressing customer concentration" is an example prompt for new content. "Define this term and use it consistently throughout" is an example for terminology. Both belong to general document editing, and tracked changes should always be reviewed before acceptance.